**Worked Example: Matching Two Fee Questions to Morningstar Plugin Skills**

An analyst using the Morningstar plugin for Claude has two questions about fund costs. The plugin includes five skills, or named capabilities for particular kinds of request, so each question has these candidates:

- `datapoint-finder`
- `fund-comparison`
- `fund-screener`
- `fund-summarizer`
- `medalist-rating-analyzer`

**Question one.** The analyst asks, "what's the datapoint for expense ratio". No fund is mentioned, and what the analyst wants is a name. This matches `datapoint-finder`, which is meant for cases where a user asks to find, browse or name a datapoint. The skill locates official Morningstar datapoint names by using topic-organized buckets. Had the analyst asked to browse datapoints instead of naming one, the same skill would apply.

**Question two.** Next the analyst wants to screen ETFs (exchange-traded funds) by fees and by Morningstar category. This is a screening request, which matches `fund-screener`. That skill is for screening funds or ETFs on six kinds of criteria: Morningstar category, ratings, fees, assets, returns or risk. Fees and category are both on that list, and a screen on assets, ratings, returns or risk would call for the same skill.

**Result.** Both questions concern costs, yet they match different skills. A request for Morningstar's official term goes with `datapoint-finder`, and a request to screen funds or ETFs by fees goes with `fund-screener`.